**Someone at Cyera called Claude an "aggregator." What did they mean by that?**

The word came from Joe Tustin, Cyera's Principal Technologist for Applied AI, who said, "Claude is now the aggregator." He meant that Claude sits between the company's systems and is connected to data Cyera already has: Snowflake tables, Salesforce data, Google Drive files and Slack conversations, among other things. Tustin said Claude knows everything about him as an employee. In his account, having Claude as the central force between everything, along with the context of how people work, makes it much more powerful.